A two-person team runs a chess tutoring site whose commentary appears word by word as Claude writes it. They are moving billing to AWS and have budgeted a week to rewrite their request builder and stream parser.

The body format and streaming protocol carry over. Claude in Amazon Bedrock serves the Messages API at a URL of this pattern, with the AWS region filled in:

```
https://bedrock-mantle.{region}.api.aws/anthropic/v1/messages
```

For `us-east-1`, the address becomes `https://bedrock-mantle.us-east-1.api.aws/anthropic/v1/messages`. This `bedrock-mantle` endpoint accepts the same request body shape as the Claude API and streams with standard server-sent events (SSE). The team's changes are the URL, the authentication (requests signed with AWS credentials, or a bearer token), and a Bedrock model ID such as `anthropic.claude-opus-5-5`.